Choir directors send a rehearsal app their song lists, and an agent returns a practice schedule. On the results screen, the developer sees two entries: the new schedule and the song list the director supplied in the first place.

In Claude Managed Agents (beta), a Files API listing scoped to a session contains the agent's outputs from `/mnt/session/outputs/` and also the input files mounted into that session. Each entry has a `downloadable` field, and skipping entries where it is false leaves out the mounted inputs before any download call. In TypeScript (`@anthropic-ai/sdk` 0.88.0 or later):

```ts
for await (const f of client.beta.files.list({
  scope_id: session.id,
  betas: ["managed-agents-2026-04-01"],
})) {
  if (!f.downloadable) continue;
  const resp = await client.beta.files.download(f.id);
}
```

With that check in place, the app shows the schedule alone.